**Fetching one Code Artifact version from the command line**

To pull a single version of a Code Artifact from a shell, send a `GET` request to `api.anthropic.com` with the Artifact ID and the version ID in the path and two headers attached:

```bash
curl https://api.anthropic.com/v1/compliance/apps/code/artifacts/$ARTIFACT_ID/versions/$VERSION_ID \
    -H 'anthropic-version: 2026-10-21' \
    -H "Authorization: Bearer $ANTHROPIC_COMPLIANCE_API_KEY"
```

The first header gives `anthropic-version` the value `2026-10-21`. The second, `Authorization`, authenticates with the Compliance API key as a Bearer token. This command calls the Compliance API operation named Download Code Artifact Version Content.